The ElevenLabs API key used with the ElevenLabs <> Claude voice assistant cookbook, part of Anthropic's claude-cookbooks repository, must carry a minimum set of four permissions. They are text to speech, speech to text, read access on voices, and read access on models. The cookbook says to make sure of these when creating the key at elevenlabs.io/app/developers/api-keys.